**Q: When I list threads for a Claude Managed Agents session, how do I tell the main one from the rest, and spot the ones a workflow made?**

Two fields answer that in Claude Managed Agents (beta). The full list includes the primary thread, and you recognize it by an empty `parent_thread_id`: `null` in the API, `None` in Python, and `""` in Go, where the field is `ParentThreadID`. All other threads are child threads. The second field, `workflow_run_id`, is `null` everywhere except on the threads of a workflow run. In Python:

```python
for thread in client.beta.sessions.threads.list(session.id):
    is_primary = thread.parent_thread_id is None
    from_run = thread.workflow_run_id is not None
```